Freight quotes take a while to come back from carriers, so a shipping broker's assistant lets the quote request run in the background while the chat goes on. The developer closes the job as soon as Claude finishes replying, and the quote never reaches the conversation.

This setup uses async tools on the Claude Messages API: the application answers a tool call with `status: "running"` and supplies the real result later. Claude can end its turn during that gap, so a response with `stop_reason: "end_turn"` may arrive while the quote call has not finished.

The broker's code should therefore keep track of every call it answered with `status: "running"`. When `end_turn` comes back and one of those calls is unfinished, the job stays open, and the application sends that call's result when it is ready. If the response is empty, it should not send a "Please continue" prompt while the call is still running.